Building a weekly fleet report takes several steps, and Claude can carry out a multi-step task of that kind using Samsara's tools. It discovers which queries the user's account makes available and executes them on live data from that account. This is how the Claude marketplace listing describes the operation of Samsara MCP, the plugin that connects Claude to a Samsara account.